Some instructions in a Claude API agent apply to one kind of task and are irrelevant to the rest. A developer can keep such guidance out of the standing context by putting it in a folder with a `SKILL.md` file. Claude sees the description by default and opens the whole file once a task requires it. A folder arranged this way is a skill, and the feature is called Skills.